**Getting SDK messages into a food-delivery backend's existing logs**

A food-delivery service writes all its server logs through one logging library. After the team adds Claude to summarize restaurant complaints, messages from the Anthropic TypeScript SDK turn up as loose console output, apart from everything else. One developer suggests overwriting the global console object to capture them.

No such patch is needed. The SDK (`@anthropic-ai/sdk`) writes to `globalThis.console` only when it has been given nothing else. The `logger` client option accepts a replacement, and most logging libraries work there, among them pino, winston, bunyan, consola, signale and @std/log.

```typescript
import pino from "pino";

const logger = pino({ level: "debug" });

const client = new Anthropic({
  logger: logger.child({ name: "Anthropic" })
});
```

One exception remains: warnings about a deprecated model or `thinking` setting still go through `console.warn`. If a particular logger fails to work with the SDK, the team can open an issue.